Agents now write a growing share of the code at Hye-jin's company, and as the only application security engineer she cannot read every change herself. Her question for any coding platform is what happens to a change between the moment it is written and the moment it goes live.

The Claude Marketplace listing for Grok Build, an AI coding platform, answers with review agents. Under the heading "Deploy secure code, every time", it says these agents check every change for vulnerabilities and suggest fixes before anything reaches production. Hye-jin notes three details in that claim. The coverage is every change, the output includes suggested fixes as well as the vulnerability check, and the timing is ahead of production. She records all three as what the listing states about Grok Build.